A figure written as $(648) million or (0.7%) marks a decrease in the tables that Claude Haiku 5.5 produced from images of Apple's earnings PDF pages. Those Markdown tables put a metric, product category or geographic segment in the first column, then the current period, the prior-year period, $ Change and % Change, with units such as "million" and period labels retained. The layout was requested in the extraction prompt, and the results appear in the sample output of the Claude Cookbook recipe "Using Haiku as a sub-agent".